**Held wait call when an async call is ended**

A held wait call is a `wait` `tool_use` block from Claude that the application has not answered yet. If the last response in `messages` contains one, or any other `tool_use` block lacking a result, at the time an async tool call on the Claude API is ended early, its answer goes in the same message as the `failed` result. The recommended answer for a wait call is:

```text
A result arrived.
```